An engineer preparing to onboard customers on Claude Platform on AWS needs a file before going on and wonders where to get it. If the company has a Claude Platform organization that has been approved to offer Enterprise Frontier Safeguards (EFS) and has accepted the EFS terms, the engineer can download it there with the API. Asking the Anthropic account team to send it works as well. Both options also apply on Claude Models on Google Cloud (Anthropic managed). The file in question is the EFS eligibility list.